**Keeping an async tool defined**

"Keep the tool defined" is a rule of async tools on the Claude API. After a custom tool's call has been answered with a running result, the tool's definition belongs in every later request of that conversation. The end of the call does not lift the rule, and a request that omits the definition returns a 400 error. An application that wants Claude to stop calling the tool uses mid-conversation tool changes for that purpose.